Server-side fallback, one of Claude Platform's ways to retry a refused request on another model, returns a single response that reports each attempt made for the request. This matters for cost accounting because the attempts are priced separately: a billed refusal at the prices of the model that declined, and the retry at the prices of the model that ran it. Server-side fallback also applies fallback credit for the developer.